**I'm adding outcomes to a TypeScript client for Claude Managed Agents that already reads events until the session goes idle. Does the exit check need rewriting?**

Leave it as it is. Outcomes, which are rubric-graded goals in Managed Agents (beta), don't change the break condition in a drain loop, the loop that consumes session events until work stops:

```typescript
if (event.type === 'session.status_idle' && event.stop_reason?.type !== 'requires_action') break;
```

The second clause keeps you in the loop when the session is only waiting on your client. Switching the check to `span.outcome_evaluation_end` alone would be a mistake. That event fires after each graded iteration, and when its `result` is `needs_revision` the session keeps running, so your client would exit while the agent is still revising.